Anthropic's Pricing page and the platform guide "Optimizing for cost and intelligence" are the two references that must be fetched before any Claude API saving is sized in the `/claude-api cost-optimize` workflow. Fetching them is a required step. The guide is one of the published sources of the workflow's measured results. Per-model prices always come from the live Pricing page and never from remembered rates.